**Q: How risky is it to replace the operator service account on a Linked billing app that already has paying customers? And is archiving it any worse?**

Both moves can interrupt billing, and archiving is the broader one. In the Linked billing beta on Claude Platform, the operator service account is the only account that can bill your linked customers, so once customers have linked, the outcomes are:

- **Changing it:** customers' OAuth tokens stop billing. If your product bills through customers' own access tokens, those requests are the ones affected.
- **Archiving it:** all billing as your app stops.

Choose the operator carefully during setup, before the first customer links, and check which app a service account operates before anyone archives it.